Supported model IDs for refusals and fallback pricing, the Claude Platform rules on charges for declined requests and their retries, group by family as follows:

- Fable: `claude-fable-5`, `claude-fable-5-1`, `claude-fable-5-2`
- Mythos: `claude-mythos-5`, `claude-mythos-5-1`, `claude-mythos-5-2`
- Opus: `claude-opus-5`, `claude-opus-5-5`, `claude-opus-5-6`
- Sonnet: `claude-sonnet-5-5`, `claude-sonnet-5-6`
- Haiku: `claude-haiku-5-5`

Fable, Mythos and Opus have three listed models each, Sonnet has two and Haiku has one.